**Q: I run a bakery and a separate catering company, each with its own books in QuickBooks. My understanding is that I can work on both in the same Claude chat. Is that so?**

Yes, that is right. The Intuit QuickBooks Plugin for Claude lets anyone who manages more than one company switch between those companies in a single conversation. You could ask for the bakery's profit and loss report, switch to the catering company, and carry on with its invoices without opening a new chat. The plugin's Claude marketplace listing puts it this way: "If you manage more than one company, switch between them in a single conversation."